**Q: Setting aside the brand and canvas ones, what other tools come with the Moda plugin for Claude?**

Eight more appear on Moda's listing in the Claude marketplace:

- `ask_expert`
- `drive_delete`
- `drive_organize`
- `drive_tree`
- `edit_apply`
- `edit_read`
- `export`
- `file_list`

Sorted by prefix, three of them begin with `drive_` (`drive_delete`, `drive_organize`, and `drive_tree`) and two begin with `edit_` (`edit_apply` and `edit_read`). The remaining three, `ask_expert`, `export`, and `file_list`, share a prefix with no other tool. These eight sit beside the plugin's four tools that start with `brand_` and its twelve that start with `canvas_`. Moda's listing names each tool without describing what it does.